Halfway through a settings screen, the admin of a podcast-ad copy tool stops: there are two storage settings and he has only one bucket. He wonders whether to go and create another.

One bucket is correct. To turn on Enterprise Frontier Safeguards (EFS) for an existing workspace in the Claude Console, he opens the workspace's **Data retention** page, selects **Enterprise Frontier Safeguards**, picks his bucket for both storage settings, selects his key if he uses one, and saves. If the page asks about end users, he answers the same way as when creating an EFS workspace. The Admin API is the other route, and it also takes the same bucket in both storage fields.

Neither route applies to the Default Workspace or a workspace on Legacy zero data retention. A workspace with traffic needs approved user profiles first, since Anthropic can refuse requests without an approved ID once EFS is on.